**Should a Haiku agent be swapped for a larger model?**

Swapping is not the only way to make a Claude Haiku agent smarter. Haiku can keep doing the work and consult an Opus or Fable model for plans and course corrections along the way. Ranked by expected cost, Haiku alone is cheapest, Haiku with such an advisor comes next, and a larger model doing the work costs most. Results are task-dependent, so measure them on the workload you actually run. Claude Platform provides this middle option in beta through the advisor tool.